A bank that wants a source-grounded credit memo for its analysts to review can capture its credit methodology and approved memo format in a skill, a folder of instructions, scripts, and templates for Claude. An agent then applies the skill to financial statements and deal documents already stored in Box. A customer testimonial quoted by Anthropic describes this workflow and says it gives banks agents for complex workflows without each being built from scratch. The agent is Box Agent, and the testimonial credits the Skills API with making the build straightforward.